**Questions and answers on the Zoom plugin's routing rules**

These answers reflect `zoom-general`, the cross-product reference skill in the partner-built Zoom plugin for Claude (`anthropics/knowledge-work-plugins`), which directs developer requests to the plugin's other skills.

**I want my own video layout on the web for a real Zoom meeting. Is that the Video SDK?**
No. The skill sends a custom web UI for a real Zoom meeting to `zoom-meeting-sdk-web-component-view` and lists `zoom-video-sdk` as the route to avoid. Its wording test is the word "meeting" appearing with custom UI, video, layout or embed, which makes the component view skill the preferred choice.

**My request concerns one Zoom product. Does it go to MCP or to REST?**
That depends on coverage. If the request is product-specific and MCP (Model Context Protocol) coverage exists, the MCP product surface is tried first. If not, the REST or SDK skills supply a deterministic implementation.

**How do Zoom webhooks deliver events?**
They arrive as an HTTP POST to an endpoint that the developer runs, and that endpoint has to be public. The skill rates webhook latency as higher than the WebSocket option and webhook setup as simpler, and calls webhooks best for most use cases.

**When is `zoom-websockets` the better fit?**
The skill recommends it for real-time, security-sensitive use. Notifications come over a persistent WebSocket, latency is lower than with webhooks, and no endpoint is exposed. The cost is a more complex setup.